In a streamed Claude API response, the record of cleared tool results and thinking blocks arrives late, alongside the `stop_reason` and the output token count. Code that tracks context editing, the beta feature enabled by `context-management-2025-06-27`, should read the stream through to that point. The record is the `applied_edits` array under `context_management`, and the event that delivers it is the final `message_delta`.